A product lead at a company that sells business software has spent years making screens easier for people to click through. Now she wonders what it would mean to design the product so that an AI finds it easy to operate, and she wants to hear from a company attempting that.

The Code with Claude session given by Ryu Yokoji, Co-Founder and CAIO of freee, speaks to her question. It presents freee as rebuilding its product from the ground up to become the SaaS (software as a service) that AI finds easiest to use. The session page gives freee's aim in these words: "so back-office work finishes itself and only the outcome reaches the customer." The rebuild is described as under way, and the aim is freee's own stated goal.